Claude for Manufacturing is a plugin in the anthropics/claude-plugins-official GitHub repository. It contains twelve skills for the work a plant runs on, including quoting make-to-order jobs, writing nonconformances and 8Ds, diagnosing breakdowns and reporting the morning numbers. Its README describes it as a reference implementation: it is not actively maintained or monitored, it does not accept contributions, and issues and pull requests may not receive a response. The project is provided AS IS, without warranty.